Automating knowledge-base ingestion for Zoom Virtual Agent, by web sync strategy or custom API connector, is covered in "Virtual Agent Knowledge Base Sync Pipeline", and campaign-based chat across a website plus Android/iOS WebView wrappers in "Virtual Agent Campaign Web and Mobile Wrapper". On the Zoom Contact Center side, feeding its signals into external systems falls to "Contact Center Integration", while event-driven engagement state with safe context switching falls to "Contact Center App Lifecycle and Context Switching". The Zoom plugin in anthropics/knowledge-work-plugins lists these guides in its `zoom-general` use-case index.